Claude in Microsoft Foundry, Claude Platform on AWS, and Claude Models on Google Cloud (Anthropic managed) are the Anthropic-operated cloud platforms for Claude, and their usage is billed through a marketplace. They differ from the partner-operated platforms, Amazon Bedrock and Claude Models on Google Cloud (Google managed), where the cloud provider invoices you. AWS and Google Cloud each appear in both groups, so the full product name, and not only the cloud, tells you which billing arrangement applies.